Developers who want a flagged request to be re-run on a different model have to set that up themselves, by opting into fallbacks and configuring them. Nothing switches on its own until they do. This applies to Claude Sonnet 5.5 and Claude Sonnet 5.6 when called through the Claude API, where automatic model switching isn't on by default the way it is in the Claude apps.